**Self-test: prompt wording that encourages Claude to call tools in parallel**

Each item concerns the Claude API, where a parallel tool call is one of several `tool_use` blocks returned in a single response. Try to answer before reading on.

**1. Which user message better invites parallel calls?** (a) "What's the weather in Paris? Also check London." (b) "Check the weather in Paris and London simultaneously."
*Answer:* (b). It frames both lookups as one simultaneous task, and it is the wording to use in place of (a).

**2. May a user message name the mechanism outright?**
*Answer:* It may. An explicit request reads: "Please use parallel tool calls to get the weather for Paris, London, and Tokyo at the same time."

**3. On Claude 4 and later models, the default level of parallelism proves insufficient. What encloses the stronger system prompt?**
*Answer:* An opening `<use_parallel_tool_calls>` tag and a closing `</use_parallel_tool_calls>` tag.

**4. Complete two sentences from that prompt:** "Prioritize calling tools ___" and, at its very end, "Err on the side of ___".
*Answer:* "Prioritize calling tools in parallel whenever possible." and "Err on the side of maximizing parallel tool calls rather than running too many tools sequentially."

**5. What does that prompt tell Claude to do with 3 files it needs to read?**
*Answer:* Run 3 tool calls in parallel, so that all 3 files are read into context at the same time.

**6. Which commands does it name, and with what rule?**
*Answer:* `ls` and `list_dir`, as examples of read-only commands. When there are several to run, the prompt says to always run all of them in parallel.